**The `multiagent` block's `advisor` member**

The `multiagent` block of an agent in Claude Managed Agents is where an advisor, a model that the agent can consult, is configured. Its `advisor` member takes a `type` of `"enabled"` and a `model`:

```
"multiagent": {
  "advisor": {"type": "enabled", "model": ...}
}
```

This is agent configuration and not a tool definition. The `max_uses`, `max_tokens` and `caching` options are not available for an advisor in a Managed Agents session, which sets it apart from the beta advisor tool declared in `tools` on a Messages request.